Rewriting the subagent tool description is a fix reserved for one symptom: Claude Fable 5.2 starting more subagents than the tasks call for. It pays off most in a harness that already invites delegation and where subagents consume a large share of tokens. A plain description, with nothing else in the prompts asking for delegation, probably needs no edit. Before touching the description, review any lines in the system prompt, skills, or agent files that tell the model to delegate.